**Our log alerts group Claude API failures by error type and `error_code`. Which bucket do rejected thinking blocks fall into?**

They don't get a bucket of their own. When content before a thinking block has changed, the Claude API rejects the request with a 400 saying the block is bound to a different conversation. Its type is `invalid_request_error`, like every other 400, and `error.details.error_code` is absent. The only reliable marker is text in the `message` field, which makes this error an exception to the usual advice against matching error text. Build the alert on this exact phrase:

```text
The block is bound to a different conversation
```

Leave out the position prefix, the suggested remedy and anything that follows, because those parts of the message can change.